**Q: We use Claude inside Word and Outlook as well as through the Microsoft 365 connector. If we block a Purview label, does that cover both?**

Yes, with conditions. Under Claude's sensitivity label blocking on the Enterprise plan, your organization selects which Microsoft Purview sensitivity labels to block. Claude then won't read files and email that carry those labels in the Microsoft 365 connector. The same holds in Claude for Word, Excel, PowerPoint, and Outlook, but there it applies when members sign in with an account in your Claude organization. All of this is on a best-effort basis: the filter depends on the labels Microsoft reports, and Anthropic says not every file or surface is covered.